Anthropic's `k12-check-for-understanding` skill, in the `anthropics/k12-teacher-skills` repository, gives Claude two rules for the prompt in each item of the student handout. The prompt must be identical to the one in the teacher file, and where the answer turns on a property only the figure shows, the prompt must name that property. The teacher file, in turn, repeats the student file's item-number, prompt, figure and choices markup verbatim. The student template's prompt slot reads:

```html
<div class="item-prompt">
  [Prompt text — identical to the teacher file. Where the answer turns on a property only the
  figure shows, this names that property.]
</div>
```